**Teaching Claude Code what an LLM gateway alias stands for**

A gateway alias like `my-proxy-model` makes Claude Code write `[claude-code:unrecognized_model]`, its report of an unknown model ID. When the alias is intentional, Claude Code can be told to handle it as a known model such as `claude-opus-4-6`, which ends the report. The mapping puts the alias on the value side and an Anthropic model ID, never a family alias like `opus`, on the key side. It goes in a settings file under `modelOverrides`:

```json
{
  "modelOverrides": {
    "claude-opus-4-6": "my-proxy-model"
  }
}
```